A finance director carefully reviews a weekly list of unusual transactions that the system produces, and he follows up on every line. The external audit liaison still asks how anyone knows that the list left nothing out.

The question points to the second half of the test. For IT-dependent manual controls, meaning manual controls that rely on system-generated information, the audit-support skill in Anthropic's finance plugin calls for two tests, not one.

The first covers the manual control itself: the review, the approval and the follow-up on exceptions. The second covers the completeness and accuracy of the underlying report or data, known as IPE, or Information Produced by the Entity. IPE testing confirms that the data the reviewer relied on was complete and accurate. The director's diligence speaks to the first test only, so the tester also examines the exception report before reaching a conclusion.